Rafael wrote a setup command for his Claude Code plugin that saves a file and then ends silently. Teammates now ask him where the file went, why their edits seem to do nothing, and whether it will show up in a commit.

The last step of `create-settings-command.md`, an example in the plugin-dev toolkit of Anthropic's claude-plugins-official repository, covers those questions. After the settings file is written, the command instructs Claude to tell the user five things. Claude reports that the file was created at `.claude/my-plugin.local.md`, summarizes the current configuration, and explains how to edit it manually if needed. It also reminds the user to restart Claude Code for changes to take effect, and notes that the settings file is gitignored and won't be committed.